Sending the latest `container` ID is permitted when an application continues a stopped Claude turn, even though `container` is not among the freely changeable fields like `service_tier` or `thread`. Further exceptions are those described for refusals and fallback and for combinations with other features. Everything else carries over unchanged, including the complete blocks, the user profile, the beta headers and the remaining request fields. This is the sameness rule for resuming requests in Resumable Messages, which is in beta.